`output_config.format` turns on JSON outputs, the Claude API feature that makes a response follow a schema. When the same request includes server tools such as web search, Python and TypeScript code should do two things differently. First, send the request through `client.messages.create()`, skipping the SDK's parse helper, because that helper reads the first `text` block. Second, find the final block whose type is `text` and parse the JSON from there. Blocks ahead of it can contain text or JSON that a model like `claude-opus-5-6` produced around the tool call.